`SessionCreateParams.builder()`, from the package `com.anthropic.models.beta.sessions`, describes a new Claude Managed Agents (beta) session in the Java SDK. The builder takes the agent through `.agent(...)`, the environment through `.environmentId(...)`, the async tools setting through `.asyncTools(...)` and a title through `.title(...)`. After creation, `session.id()` returns the session's ID.

```java
// agent and environment were created earlier
var session = client.beta().sessions().create(SessionCreateParams.builder()
    .agent(BetaManagedAgentsAgentParams.builder()
        .id(agent.id())
        .version(agent.version())
        .build())
    .environmentId(environment.id())
    .asyncTools(BetaManagedAgentsSessionAsyncToolsEnabledParams.builder().build())
    .title("Quickstart session")
    .build());
System.out.println("Session ID: " + session.id());
```